While testing an integration for a property-management platform, a junior developer named Wen reads back a newly registered landlord's record and finds the descriptive fields present but empty. She asks whether Anthropic will fill them in or check them.

The Claude API lets a platform register each end customer as a user profile. The object `UserProfileExternalUserDetails` holds details about the entity the profile represents, as the platform states them. Anthropic does not verify these details, so they are the platform's own claims about its customer.

The empty fields are expected. Every field of `UserProfileExternalUserDetails` is present, and each one is `null` until the platform supplies a value. Wen's code therefore does not need to test whether a field exists. It needs to handle `null`, which here means that her platform has not yet provided that detail about the landlord.